**Blocking a tool while a Claude Code skill is active**

A skill that runs a background loop may need calls to the `AskUserQuestion` tool refused. Claude Code denies calls to any tool named in the skill's `disallowed-tools` frontmatter field, written in `SKILL.md` as a YAML list or as a string split by spaces or commas. When the skill doesn't set `context: fork` to run in a subagent, the block begins at invocation, whether by you or by Claude, and lasts until that turn ends. `EndConversation` stays available as long as some other tool remains, the same limit that deny rules have.

```yaml
---
disallowed-tools:
  - AskUserQuestion
---
```